**`sandbox.allowUnsandboxedCommands` set to `false`**

Setting `sandbox.allowUnsandboxedCommands` to `false` in Claude Code makes it ignore `dangerouslyDisableSandbox`, the parameter Claude uses to retry a command outside the sandbox. That holds when the value in effect comes from user settings, the `--settings` flag, or managed settings. By default it also holds when the value in effect comes from a project file (`.claude/settings.json`) or a local file (`.claude/settings.local.json`). While the sandbox is running, Claude's commands are then sandboxed, with one exception: commands that match an entry in `sandbox.excludedCommands`.